**`ingest` vs. `read` in an Enterprise Frontier Safeguards S3 setup: same prefixes, same key permissions?**

They differ on both. With customer-owned storage for Enterprise Frontier Safeguards (EFS, in beta), a workspace's Sealed Safety Data is kept in your own Amazon S3 bucket, and Anthropic reaches it through IAM roles in your account.

- The role ending in `ingest` writes Sealed Safety Data under `slab/` and `media/`. On the bucket's KMS key, it has `kms:GenerateDataKey` and `kms:Decrypt`.
- The role ending in `read` reads under `slab/`, `media/` and `slab-manifest/`, and lists those three prefixes. Its only key permission is `kms:Decrypt`.

The reading role therefore covers one extra prefix, `slab-manifest/`, but has no `kms:GenerateDataKey`.